**Q: My understanding is that most manufacturing ERPs have an API these days, though you may have to pay extra to use it. Does Claude for Manufacturing's guidance agree?**

It does. The known-systems reference (`known-systems.md`) in the plugin's `custom-connector` skill says most of the ERPs plants run have REST or OData APIs, and that API access is sometimes a separately priced license tier. The ERPs it names are SAP S/4HANA and ECC, Infor M3, Infor CloudSuite/LN, Epicor Kinetic, Plex, Global Shop, JobBoss and E2. For SAP specifically, it notes that OData services and the BTP layer are exposed. "Most" is not all: the same file describes Global Shop, JobBoss and E2 as typically on-prem SQL.